Nobody at the solar-panel installer could say who had changed the Claude agent that drafts customer quotes, or when. The company's network, databases and queues all changed through pull requests and Terraform plans, while the agent was adjusted by hand whenever someone had a spare minute.

The Anthropic Terraform provider closes that gap by managing Claude Platform resources as code. The agent and the environment its tools run in become resource blocks in a `.tf` file. An edit to them is reviewed like any other infrastructure change, previewed with `terraform plan`, and carried out with `terraform apply`. The team needs no second process for its Claude resources, because they follow the workflow that the rest of the infrastructure already uses.

The provider is in beta, so its resource types and arguments can change. Committing the Terraform lock file lets the team decide when to adopt such changes.